**`transformations` applies to its own block only**

`transformations` on a Claude image content block affects that block and no other. The Messages API compares each image with its own `oversized_image` value, so settings can differ inside one request. Below, a screenshot that will be clicked is set to `"error"`, and a logo omits the field and keeps default downsizing.

```json
[
  {
    "type": "image",
    "source": { "type": "base64", "media_type": "image/png", "data": "..." },
    "transformations": { "oversized_image": "error" }
  },
  {
    "type": "image",
    "source": { "type": "base64", "media_type": "image/png", "data": "..." }
  }
]
```